**Budgeting for the whole job instead of one reply**

The Claude Messages API suits custom agent loops, and a developer who builds one may care about token use across the entire run. A research agent that searches, reads and then writes a report is an example. Claude Platform can give Claude a token budget that covers the full agentic loop, with the qualification that the budget is advisory. The feature is task budgets, configured through `output_config.task_budget`.